An Enterprise Admin API key, used to call the Admin API in a Claude Enterprise organization, doesn't expire. Turning on the organization's IP allowlist (beta) doesn't change that. The allowlist, a list of trusted IP ranges, limits where a key that covers only this organization works, but it places no limit on how long the key works.